**Q: We only ever use Opus. What prefix length does each Claude Opus version need before prompt caching works?**

There are four different minimums within the Opus line:

- **512 tokens:** Claude Opus 5.6, Claude Opus 5.5 and Claude Opus 5 (confirm these values in the prompt caching docs before depending on them)
- **1024 tokens:** Opus 4.8, Opus 4.1 and Opus 4
- **2048 tokens:** Opus 4.7
- **4096 tokens:** Opus 4.6 and Opus 4.5

Read in version order, the number rises from 1024 on Opus 4.1 to 4096 on Opus 4.5 and Opus 4.6, then steps down through 2048, 1024 and 512. You can't infer it from the version number. A prefix under the minimum is skipped without an error, even when it carries `cache_control`.